Wrong domain or ID is one of the reference entries for MCP tunnels in Claude Enterprise, and it addresses a specific error: setup saved a domain or an ID that is incorrect. Its remedy is to correct the value that setup stored. Setup here means deploying the tunnel stack, the software that runs on your own pods or hosts, either with Helm on Kubernetes or with Docker Compose on a Linux host. The entry is listed separately from Setup repairs, which deals with running setup again and revoking an unused certificate authority.